For cases such as rootless podman or Chromium, Claude Code 2.1.305 made it possible for commands running in the sandbox on Linux to create user namespaces. The capability has a cost that Anthropic's changelog states directly, since commands given it can get around the file protections of the sandbox. The setting that permits it is `sandbox.allowNestedUserNamespaces`.